Claude Sonnet 5 no longer supports manual extended thinking, the mode configured with this parameter:

```
budget_tokens
```

Anthropic's changelog states that the feature is removed and that using it returns a 400 error, meaning the request is rejected. The warning is addressed to developers migrating from Claude Sonnet 4.6. On Claude Sonnet 5, adaptive thinking is on by default.